Samir is writing a script that pulls reports for his company's past Zoom meetings, and he notices that some meeting identifiers have a slash in them. He is unsure how to place such a value in a URL path. The Zoom plugin's minutes-calculation guide has a note for this: a meeting UUID containing `/` or `//` must be double-encoded before it goes into a Zoom Reports API URL, meaning `encodeURIComponent` is applied twice.

The guide's `getMeetingUsage` function checks for a slash and leaves other IDs as they are:

```javascript
const encodedId = meetingId.includes('/')
  ? encodeURIComponent(encodeURIComponent(meetingId))
  : meetingId;
```

Samir then uses `encodedId` in paths such as `https://api.zoom.us/v2/report/meetings/${encodedId}` and `https://api.zoom.us/v2/report/meetings/${encodedId}/participants`.